The "≤10 rule" belongs to the lead-triage skill in Anthropic's Small Business plugin. It governs how many leads appear in the ranked output: if the owner's list holds 10 leads or fewer, every one of them is shown. The skill's happy-path example applies it to a sample list of seven, opening with the line "7 leads → show all (≤10 rule)" before presenting the leads in priority order.